An analyst sees a column estimating how long each product's stock will last and wants to reproduce the figure herself. In the `weekly-report` skill of StockPilot, the simulated inventory project in Anthropic's anthropics/cwc-workshops repository, that figure is called days of cover, and the formula is:

```
on_hand / avg_daily_sales
```

Average daily sales comes from the last 14 days of `/mnt/user/data/sales_history.csv`. For example, an item with 60 units on hand that averaged 5 sales a day over those 14 days has 12 days of cover.

The report uses the number twice. The Low Stock table is ordered by it, with the lowest `days_cover` first, and the Forecast Risk section applies a threshold of under 14 days of cover to promoted or seasonal SKUs.